**Should I just switch all my agents to programmatic tool calling?**

Not all of them. Programmatic tool calling on the Claude API has the model write one script that makes the tool calls from a code execution container, and the model reads only what the script prints. It pays off when a job involves many tool calls or large results, such as totaling payouts across many pages. Skip it in two cases. One is when the model needs to read each result before choosing the next call, since it isn't sampled between the script's calls. The other is when a job makes only a few calls with small results, because starting the container and writing the script add a fixed overhead.